A platform administrator copies the location settings out of one API response and plans to paste them into her next request body. She notices that the response shows three settings, while she remembers being able to set only two.

She remembers correctly. In the example response of the Claude API's Update Workspace endpoint (`POST /v1/organizations/workspaces/{workspace_id}`), the `data_residency` object has three fields:

```json
"data_residency": {
  "allowed_inference_geos": "unrestricted",
  "default_inference_geo": "global",
  "workspace_geo": "us"
}
```

The request's `data_residency` parameters list only two of them. `allowed_inference_geos` names the permitted inference geos, either `"unrestricted"` or a list of `"global"` and `"us"`. `default_inference_geo` is the geo applied when requests omit the parameter, and it must be among the allowed geos unless those are `"unrestricted"`. `workspace_geo` appears in the response but is not a listed request parameter, so she builds her request from the other two.